`web_search_20250305` and `web_fetch_20250910` are the basic versions of web search and web fetch, two server tools that the Claude API runs on Anthropic's side. Both are eligible for Zero Data Retention (ZDR). Their successors, the `_20260209` and later versions with dynamic filtering, differ on this point. Dynamic filtering applies filters to search results and relies on code execution internally, so those newer versions are not ZDR-eligible in their default configuration.